After a long conversation with Claude, a grant writer has a background section full of figures and references. She doubts two of the paragraphs and wishes someone could give them a second read before the deadline.

A new chat with Claude can provide that check. To look for hallucinations, meaning details that an AI model has made up, a user can start a new chat, supply the doubtful answer and make two requests: find errors in it, and confirm that the sources support the statements. The grant writer can paste her paragraphs into a new conversation and write, "Find errors in this text, and confirm that the sources listed support each statement." Because a grant application is critical work, she should then cross-reference the numbers, dates and citations with trusted sources as well.